Between tool calls, a parcel-tracking agent saves each assistant message to a database, one row per content block, and rebuilds it sorted by block type. On Claude Opus 5.6, the request that returns the carrier lookup result gets a 400 error.

The rebuild is the cause. Claude Opus 5.6 always thinks, so its messages can include `thinking` blocks, and those must go back unchanged when tool results are returned. Blocks that were edited, reordered or partly dropped produce a 400 error. Sorting by type reorders them, and skipping rows with no text drops some.

Store the assistant message as one unit and send it back exactly as received. Keep the empty `thinking` blocks too. Empty is their default state on Claude Opus 5.6, and they still belong in the echoed message.